Time-to-assignment is the delay from the moment a customer submits a support ticket to the moment the ticket is assigned. It is a common success criterion for ticket routing, relevant to Claude-based routers and to systems without an LLM. Shorter delays generally lead to quicker resolutions and better customer satisfaction. An average below 5 minutes is what best-in-class systems often achieve, and many aim further, for near-instantaneous routing, which LLM implementations make possible.